**"Also review" on the Claude for Government Readiness page**

**Also review** is a heading on an organization's Readiness page in Claude for Government, the page that shows what is still needed before members can use Claude. The first unfinished required step is presented on its own, and the other unfinished steps are listed under **Also review**, each with its reason. An organization owner should check these steps too if members can't use Claude.